**What to keep and what to answer after each model turn**

Two questions follow every Messages API response in an agent loop: what goes into the conversation history, and which blocks need a reply? For history, store everything unchanged, thinking included, with no trimming or rewriting. For replies, answer only the calls that your own code executes. The Claude Cookbook's Python recipe on multi-agent latency pressure and budgets follows both rules: it appends the response content as returned, and it sends a `tool_result` just for client-side `tool_use` blocks.